An IT administrator at a logistics firm uploads a corrected build of a company add-on, then hears from a dispatcher that nothing has changed on her side. He wonders whether the upload failed.

One explanation lies in how the Claude API's organization endpoints treat new Plugin versions. When a version is added to an organization-owned Plugin with `POST /v1/organizations/plugins/{plugin_id}/versions` (Create Plugin Version), it normally becomes the version served to the organization's members. There is one exception: if the Plugin's served version has been pinned, the newly uploaded version does not take over as the served one. The administrator should therefore check whether the served version of that Plugin is pinned before concluding that the upload went wrong. For an unpinned Plugin, members are served the new version once it is created.